Mei has just registered an outside key with her company's Claude Platform organization, and her team lead asks whether it has been checked. Her script only fetches the key's record and prints it, and she wants a call whose purpose is the check itself.

For an organization's external key, the Anthropic Python SDK has a dedicated method: `client.organization.external_keys.validate(external_key_id)`. It takes the key's ID as its only argument and sends POST /v1/organizations/external_keys/{external_key_id}/validate.

```python
# client is the SDK client
result = client.organization.external_keys.validate(external_key_id)
print(result)
```

Validation is a different operation from the fetch Mei was running. `retrieve(external_key_id)` is a GET on /v1/organizations/external_keys/{external_key_id} and returns an `ExternalKey`. `validate` is a POST with `/validate` appended to that path and returns an `ExternalKeyValidateResponse`. She adds the `validate` call to her setup script, after the step that creates the key.